The effort parameter steers how much a Claude model thinks under adaptive thinking, the mode in which the model decides its own amount of thinking. Its default on the Claude API varies by model. Claude Fable 5.2 defaults to `high`. Claude Opus 5.6, Claude Sonnet 5.6, and Claude Haiku 5.5 each default to `medium`. Among these four models, Claude Fable 5.2 is the only one whose default is `high`.